For an acquisition that needs an accretion/dilution analysis, sources and uses, pro forma financials, and a view of sensitivity to purchase price and synergies, Anthropic's Investment Banking Plugin has a single command that produces all of them. The plugin is in the anthropics/financial-services repository, and the M&A command is `/merger-model [deal]`, called for example by naming who is acquiring whom:

```
/merger-model Acquirer acquiring Target
```